Threshold compaction (beta) and on-demand compaction are two kinds of compaction that Claude Platform supports side by side. Both summarize conversation context, and they differ in what starts the summary. Threshold compaction has the API produce it automatically when the conversation reaches a configured token count. On-demand compaction leaves the timing to the developer, who decides when the summary is written.